**Q: Our agent configs live in version control, and every change gets reviewed. Am I right that this covers the entry level in Anthropic's Zero Trust guide, and that signing comes next?**

Yes, provided you also keep the full change history. In Anthropic's "Zero Trust for AI agents" guide, the Foundation tier of configuration integrity is version-controlled agent configurations: store them in version control systems, require review for configuration changes, and maintain a history of all changes. The next tier, Enterprise, is signed configurations with deployment verification. That means cryptographically signing approved configurations, verifying signatures before deployment, and rejecting any configuration that is unsigned or invalidly signed. The guide says Enterprise is where most organizations should aim.